**Looping over every channel to make Claude consistent**

*Q: I want Claude to act identically across our whole Slack workspace. My plan is a for-loop that updates each channel in turn. Is there a smarter way?*

Skip the loop and make one workspace update. With the Claude Tag API (beta, for Claude Enterprise organizations only), call `client.beta.organization.claude_tag.slack_workspaces.update` in the Python SDK, passing the workspace's `slws_` ID and the settings to change. List Slack Workspaces returns that ID.

The new value reaches every channel that doesn't set its own, so a channel that stores a value keeps using it. Instructions follow a different rule: a channel's own instructions are added to the workspace's. If the setting you're changing is the guest policy, be aware that the change can end Claude's running sessions in channels that inherit it.